For months Dmitri was the only person using his code-review agent, so he hard-coded his own GitHub token at the point where each session is created. Now a dozen outside developers have signed up, and every one of them would be acting through his account.

That shortcut is workable in Claude Managed Agents for a one-tenant setup. It falls apart the moment there are end users, because each needs a GitHub credential of their own, kept isolated from the others.

Vaults are the fix. A vault is a per-user container of credentials. Dmitri creates one for each developer with `client.beta.vaults.create` in the Python SDK, attaches that developer's token with `client.beta.vaults.credentials.create`, and passes `vault_ids=[vault.id]` on `client.beta.sessions.create` whenever he starts a session for that person. The single hard-coded token can then be removed.